**Q: We deploy the same Claude-calling service to two places: a cluster that issues workload identity tokens and a host that issues nothing like that. Can both use Workload Identity Federation?**

Only the cluster can. Workload Identity Federation (WIF) lets code in CI, on a server, or in a cluster call the Claude API with short-lived tokens, but it needs an identity provider, meaning a service that gives the workload a signed token saying what it is.

Where that token exists, WIF leaves you with no key to create, copy, or rotate. Where the host gives your code no such token, use a Developer API key, a secret that you create and send with each request. Keep `ANTHROPIC_API_KEY` unset on the cluster, since the SDK prefers that variable over WIF.